Kwame administers his company's Claude API access, and developers keep forwarding him failures from their prompt-size checks with the note "looks like an account thing." He had been filtering for status 403 to find the ones meant for him, and the filter caught very few.

Those checks call `POST /v1/messages/count_tokens` on the Claude API, and the status is a poor filter here. Three relevant codes come with HTTP 400: `organization_on_hold`, `organization_url_fetch_disabled` and `claude_code_key_creator_not_member`. The code `organization_media_urls_disabled` differs, arriving with HTTP 403.

Each value sits in `error.details.error_code` of the response body. Kwame can ask developers to include that field in their reports and rebuild his filter around the four code names, covering 400 as well as 403 responses.